`structured_content` is a field on a Model Context Protocol (MCP) tool result, the `CallToolResult` of the MCP Python SDK (2.4.0 or higher). The Python "Build an MCP client" tutorial uses it as a fallback when preparing a result for Claude. If the field is not `None` and the result has no non-empty `TextContent` block, the client serializes it with `json.dumps` and adds it as a text block.

```python
has_text = any(isinstance(block, TextContent) and block.text for block in result.content)
if result.structured_content is not None and not has_text:
    content.append({"type": "text", "text": json.dumps(result.structured_content)})
```